A game developer named Wen installed a plugin that restyles her coding sessions in Claude Desktop. A colleague had told her that it also made noises, yet her session was silent, and she started checking her audio output and restarting the app.

Nothing was broken. Claude Desktop v6.28899.6 (2026-11-20) added message styles and sound to plugin themes in Code, the part of the app for Claude Code sessions. Sound from a plugin theme plays only after the user presses the speaker in the session's title bar, so a session with such a theme is quiet until then. Wen needed to look at the title bar of her Code session and press the speaker there.